`inferenceProvider` does not have to appear in the MDM profile when Claude Desktop is deployed with a bootstrap server, an HTTPS endpoint the organization hosts to return each user's configuration as JSON. The bootstrap response supplies the value. The profile carries the keys that point at the server, such as `bootstrapUrl`, plus `bootstrapOidc` if a separate identity provider is used. Include `inferenceProvider` in the response itself, since a key that the server can set isn't inherited from MDM.